In the Claude app, nothing starts until the user opens a chat, and the user then works together with Claude. Anthropic also offers an agent that approaches the user instead. It reports what needs attention every morning, accepts tasks by message, and gets in touch once a task is finished or requires approval. This second product, running on Opus 5.5 in research preview, is Claude Duet.